**Q: We already run Claude Models on Google Cloud (Anthropic managed) in one Google Cloud project. If I create a second project, does it just reuse our existing Anthropic organization?**

It doesn't. In Claude Models on Google Cloud (Anthropic managed), each Google Cloud project has its own Anthropic organization, so you repeat setup in every additional project. Step 1 is subscribing in Google Cloud Marketplace, and the repeat begins after it, at step 2, where you enable two services:

```bash
gcloud services enable claude.googleapis.com \
  anthropic-managed-claude.cloudpartnerservices.goog \
  --project=my-project-id
```

Replace `my-project-id` with the new project's ID. The first service serves the API, and the second attributes the project's usage to your subscription. Then carry on through the remaining setup steps, including setting up the Anthropic organization for that project.